**Would `"clear_at": "next_assistant_message"` work? And could I use the field to make one of Claude's own replies drop out later?**

Neither works. In the Claude Messages API, `clear_at` (beta header `mid-conversation-system-clear-at-2026-08-21`) controls when a mid-conversation system message stops reaching the model, and it accepts exactly two values. `"never"`, the default, renders the text on every request. `"next_user_message"` renders it only until a later user message exists. Any other value fails with `Input should be 'next_user_message' or 'never'`.

The field is also limited to `role: "system"` messages. Setting it on an assistant message or a user message fails with `clear_at is only permitted on role 'system' messages`.